**My Managed Agents coordinator can already spawn copies of itself. How do I add a Haiku worker without losing that?**

Put both in the same roster. In Claude Managed Agents (beta), the `predefined_agents` list under `subagents` accepts an agent ID string for the worker, such as one on `claude-haiku-5-5`, and `{"type": "self"}` for copies of the coordinator. In the Python SDK, this goes inside the coordinator's `multiagent` block of type `multiagent_20261001`:

```python
"subagents": {"type": "enabled", "predefined_agents": [worker.id, {"type": "self"}]}
```

Order of creation matters. Call `client.beta.agents.create(...)` for the worker first, because `worker.id` has to exist before the coordinator can reference it. The entry is only a reference, so the worker keeps its own `model`, `system` and `tools`.